**Q: Runner log keeps repeating `Poll failed` with a connection error, and the error never mentions our Agent Proxy. What now?**

Treat it as a failed runner token check, the check confirming that a Claude Code self-hosted runner registers through the self-hosted Agent Proxy (public beta). Besides looking at `last_poll_at` in `/healthz` and the output of `claude self-hosted-runner decode-token`, that check fails when the runner keeps logging `Poll failed` with a connection error that doesn't name the proxy.

Whenever the check fails, take these steps:

1. Update every copy of the proxy.
2. Check that no device removes headers or query parameters.
3. Replace the runner.

If that doesn't help, contact your Anthropic account team.